# Troubleshooting: Claude's web search returns HTTP 200 but no results

**Symptom.** A Claude Messages API request with the web search tool succeeds at the HTTP level, yet the application finds no search results to show.

**First check: the shape of `content`.** Find the `web_search_tool_result` block, which reports a search's outcome. Tool failures, rate limiting included, do not change the HTTP status. The API answers 200 and places the failure in this block, with one error object where the list of results would be:

```json
{
  "type": "web_search_tool_result",
  "tool_use_id": "srvtoolu_a93jad",
  "content": {
    "type": "web_search_tool_result_error",
    "error_code": "max_uses_exceeded"
  }
}
```

Read `error_code` to find the cause:

| `error_code` | Cause |
|---|---|
| `too_many_requests` | The rate limit was exceeded. |
| `invalid_tool_input` | The search query parameter was invalid. |
| `max_uses_exceeded` | The maximum number of web search uses was exceeded. |
| `query_too_long` | The query is over the maximum length. |
| `request_too_large` | The search request is too big, typically because of a long domain filter list. |
| `unavailable` | An internal error occurred. |

**Second check: an empty list.** If `content` is `[]`, nothing failed. The search ran and matched no pages.

**Third check: the search has not run yet.** Look at `stop_reason`. A value of `"tool_use"` appears when Claude called web search and a client tool (a tool that your application runs) in one group of parallel calls. The API holds the search back in that case. Send the client tool results, and the search runs during that next request.